Two to four parallel items of about the same length, like the buckets of an exit-ticket sort or summaries of each tier, are written as a `cards` block in the `lesson.json` of the `k12-lesson-plan-creation` skill (repository anthropics/k12-teacher-skills). Once the items run long or uneven, the skill rules out cards and calls for a `list` instead. When order matters, as with procedure steps or the problem set, that list gets `ordered: true`. When several separate items need one title over them, it gets a `label`.

```json
{"type": "list", "label": "…", "ordered": true, "items": ["…", "…"]}
```